# How to list every permission an RBAC Role grants

An RBAC (role-based access control) Role bundles a set of permissions. The Claude API returns that set through List RBAC Role Permissions, an endpoint in the beta API reference. The RBAC Roles API is available to Claude Enterprise organizations only.

**1. Send the first request.** The route is `GET /v1/organizations/rbac_roles/{rbac_role_id}/permissions`, and the `rbac_role_id` path parameter is the ID of the role to inspect.

```bash
curl https://api.anthropic.com/v1/organizations/rbac_roles/$RBAC_ROLE_ID/permissions \
    -H 'anthropic-version: 2026-10-21' \
    -H "Authorization: Bearer $ANTHROPIC_API_KEY"
```

The key travels as a Bearer token in the `Authorization` header. The `anthropic-version` header is optional.

**2. Choose a page size.** Without a `limit` query parameter, a page holds up to 20 items. Set `limit` to any number from 1 to 1000 to change that.

**3. Read the response.** The `data` field is an array of `BetaRBACRolePermission` objects. The boolean `has_more` says whether results exist beyond this page, and `next_page` is an opaque cursor string or null.

**4. Follow the cursor.** When more results remain, copy the `next_page` value into the optional `page` query parameter of the next request.

```bash
curl "https://api.anthropic.com/v1/organizations/rbac_roles/$RBAC_ROLE_ID/permissions?limit=1000&page=$NEXT_PAGE" \
    -H 'anthropic-version: 2026-10-21' \
    -H "Authorization: Bearer $ANTHROPIC_API_KEY"
```

Pass the cursor along unchanged, since it is opaque. Repeat step 4 until `has_more` is `false`, at which point the collected `data` arrays hold all of the role's permission rows.